`claudeAiImport.bannerBehavior` set to `off` keeps the import prompt from showing in third-party (3P) deployments of Claude Desktop. The setting became relevant with v18.57950.1 (2026-12-08), which changed the prompt to show by default under two conditions: `claudeAiImport.enabled` is on, and Claude finds earlier sessions on the device.